Picking a model, capping output tokens, adding a user message and attaching a tool use familiar method names when a Claude request is prepared for the Message Batches API in Java. The calls are `.model()`, `.maxTokens()`, `.addUserMessage()` and `.addTool()`, the same ones found on the Anthropic SDK's `MessageCreateParams` builder. What changes is where the chain starts:

```java
BatchCreateParams.Request.Params params = BatchCreateParams.Request.Params.builder()
    .model("claude-opus-5-6")
    .maxTokens(16000L)
    .addUserMessage("Summarize climate change impacts")
    .build();
```

For batched requests, the starting point is `BatchCreateParams.Request.Params.builder()`.